**Archiving a vault from the command line with an API key**

To archive a vault (the Claude API's credential store for agents in sessions) from a shell, send an empty POST: the request carries no payload, so it sets `Content-Length: 0`. The API key travels in the `Authorization` header after the word `Bearer`, alongside the version and beta headers.

```bash
curl https://api.anthropic.com/v1/vaults/$VAULT_ID/archive -X POST \
    -H "Authorization: Bearer $ANTHROPIC_API_KEY" \
    -H 'anthropic-beta: managed-agents-2026-04-01' \
    -H 'anthropic-version: 2026-10-21' \
    -H 'Content-Length: 0'
```

This command calls the beta endpoint named Archive a Vault.